A data engineer asks Claude in a Slack thread to download a reference file from a supplier's server, and the request never gets through. A few minutes earlier, in the same thread, Claude pushed a branch to GitHub without trouble.

Both results fit how Claude Tag works in an Anthropic-hosted environment. Agent Proxy, the network layer between the thread's sandbox and external hosts, blocks any outbound request that none of three things allows: a credential's allowed websites, an allowed domain, or the environment's network access level. The supplier's host matched none of them. The push took another route, because GitHub API requests and git operations go through the separate GitHub proxy.

An admin can fix the download by adding the supplier's host as an allowed domain, or by listing it in a credential's allowed websites if the server needs authentication.